**Using strict tools on the Claude API, I got a `max_tokens` stop with no `tool_use` block at the end. Can I conclude that Claude wasn't trying to call anything?**

No. When strict tools are in use, a response that hits the `max_tokens` limit can omit the interrupted tool call altogether, so its absence proves nothing. Retry with a higher limit after every `max_tokens` stop, without inspecting the content. In the Python SDK:

```python
if response.stop_reason == "max_tokens":
    response = client.messages.create(
        model="claude-opus-5-6",
        max_tokens=4096,
        messages=messages,
        tools=tools,
    )
```

Testing whether `response.content[-1].type` equals `"tool_use"` is the pattern for requests without strict tools, and under strict tools it can miss a truncated call. If Resumable Messages (beta) are enabled on the request, handle the stop by that feature's steps instead.